Rafael's law office ran out of seats in its Claude Enterprise organization, which left several paralegals listed in the synced directory without becoming members. He has just bought more seats and is thinking of removing each paralegal from the Identity Provider's application and adding them back to force things along.

There is a button for this. The office uses SCIM directory sync, which provisions users from Identity Provider assignments and is available on Enterprise plans but not Team plans. Once seats are available, Rafael returns to Organization settings > Organization and access and clicks "Sync now," next to Directory sync (SCIM). That triggers a sync that provisions accounts for the users not yet added as members. The same page shows the number of available seats, so he can confirm that the purchase covers all the paralegals before clicking.